**Q: How do I get a new app onto the Cardputer-Adv without flashing the firmware again, and what goes in the port argument?**

Run `install_apps.py` from inside your local `build-with-claude` clone. The cardputer-buddy skill in Anthropic's cwc-makers plugin gives this command for pushing without re-flashing:

```bash
python3 onboard/scripts/install_apps.py --port <PORT> --src buddy
```

The `--src buddy` argument names the `buddy/` directory, the MicroPython payload for the device, and new apps go in `buddy/device/apps/`. Replace `<PORT>` with whatever the `detect.py` script reported on its last run. The skill's example values are `/dev/cu.usbmodem1101`, `/dev/ttyACM0` and `COM3`. With the second of those, the command reads:

```bash
python3 onboard/scripts/install_apps.py --port /dev/ttyACM0 --src buddy
```